**My team calls Claude through Microsoft Foundry, and I figured strict tools were exclusive to Anthropic's own API. Am I out of luck?**

You're covered. Strict tool use (`strict: true` on a tool definition, which makes Claude's tool inputs match your JSON Schema) is available through the Messages API on Microsoft Foundry, with stable status. It isn't limited to Anthropic's first-party API. The full set of platforms is:

- Claude API
- Amazon Bedrock
- Amazon Bedrock (bedrock-runtime)
- Claude Platform on AWS
- Claude Models on Google Cloud (Anthropic managed)
- Claude Models on Google Cloud (Google managed)
- Microsoft Foundry

The feature is stable on each of these, and it is available for all models.